Updating the pooler first doesn't solve the 0.20.0 upgrade of self-hosted Claude Managed Agents, since the release still running can stall behind PgBouncer 1.26 or later. Keeping an earlier PgBouncer isn't safe either, because on 0.20.0 it can end agents' sessions for good. Both problems concern PgBouncer's transaction mode, including the PgBouncer built into Azure. The way through is to exit that mode ahead of the upgrade. Once you're certain that 0.20.0 stays, 1.26 or a newer PgBouncer lets you return to transaction mode.